The Contact Signals guide, a reference file in the partner-built Common Room plugin's contact-research skill, counts company expansion as a job/professional signal. It identifies expansion by new hires in the contact's team. The guide's interpretation is that budget may be available, stated as a possibility, and that the situation is an expansion opportunity. The plugin is part of Anthropic's knowledge-work-plugins GitHub repository.